**Side-menu search panel in the Claude mobile apps: does it count as chat search or as name lookup? Claude Enterprise, CMEK.**

Name lookup. That panel belongs to the group of search boxes that find items such as projects, artifacts, or members by name, and those boxes send the typed terms in the request URL. In an organization with a customer-managed encryption key (CMEK), the terms might therefore be recorded in logs outside your key.

The category decides which fix applies. Updating to Claude for iOS 1.260916 or Claude for Android 1.261123 keeps chat search terms out of the URL. Those version thresholds are for chat search, so don't count on them for the side-menu panel.